# Inference data privacy in the `anthropic_beta_workspaces` data source

The Anthropic Terraform provider, which is public beta software, includes a data source named `anthropic_beta_workspaces`. It returns Workspaces in a read-only list called `items`. Each item has an attribute named `inference_data_privacy`, which describes where the Workspace's retained inference data and transcript copies go and whether Anthropic's human review applies. Terraform reads this attribute only if `efs-2026-10-01` is in `betas`, the list of values sent in the `anthropic-beta` header.

Three read-only attributes are nested inside `inference_data_privacy`, and each answers a different question.

The first, `human_review`, holds the Workspace's human review setting. Its `type` string takes one of two values, "disabled" or "enabled". A value of `disabled` is not sufficient on its own: human review is off only while the setting is `disabled` and Anthropic's approval stands.

The second, `safeguards_storage`, reports the destination of the data that Anthropic's safeguards systems retain for the Workspace. It has three nested attributes: `external`, `internal` and `none`.

The third, `transcripts_storage`, reports where copies of the Workspace's transcripts and its cases go. Cases are Anthropic's safety findings about those transcripts. This attribute also nests `external`, `internal` and `none`.

Both storage attributes carry the same caution, which is that a recent change may not have taken effect yet. They differ in when they have a value. `safeguards_storage` is included even if the organization doesn't have External Storage enabled, while `human_review` and `transcripts_storage` each have a value only if the corresponding feature is enabled.